**Research preview tunnel: how to recognize one before scaling out**

A research preview tunnel is an MCP tunnel in claude.ai that can be identified from its page. The page shows a **Beta** badge, shows **Beta token**, or has no **Connect tokens** section. Any one of these is enough. If you have such a tunnel and want to serve it from several clusters or hosts in Claude Enterprise, read "Upgrading from research preview" first.